Finding how many host minutes a single Zoom user accumulated between two dates takes one Reports API request in the Zoom plugin's minutes-calculation guide. The request goes to `https://api.zoom.us/v2/report/users/{userId}/meetings`, passing `from`, `to` and a `page_size` of 300. Meeting durations from the response are added together as `totalHostMinutes`, and the length of the meetings array gives the meeting count. The function is named `getUserMeetingReport(userId, from, to)`.

```javascript
const totalMinutes = response.data.meetings.reduce(
  (sum, m) => sum + m.duration, 0
);

return {
  userId,
  period: { from, to },
  totalMeetings: response.data.meetings.length,
  totalHostMinutes: totalMinutes,
  meetings: response.data.meetings
};
```